Priya teaches an evening course on developer tools, and a student asks whether there is anywhere to see how Anthropic's own staff set up their coding assistant, rather than a generic tutorial. She can point the student to the `claude-code/` directory of the GitHub repository anthropics/claude-code-playground. Titled "Claude Code setups", it shows how people on the Anthropic DevRel team actually configure Claude Code, and each subdirectory holds one kind of setup.

Priya adds a caution before the student copies anything. The directory's README says: "These are personal setups shared as-is, not recommendations." The repository as a whole is not an official Anthropic product, and its examples may break as Claude Code, the Claude API and the models change. The student should read each setup as one person's configuration.